**Q: We run the same prompt on several Claude models and want thinking on all of them. What do we send, and will every response then carry a thinking block?**

On `claude-opus-5-6`, send nothing extra, since thinking is on by default. For a Claude 4.6 or later model that has it off by default, include this in the Messages API request:

```
thinking: {"type": "adaptive"}
```

Don't count on a `thinking` block every time, though. With `claude-opus-5-6`, for example, Claude might skip thinking on a simple question and return only the `text` block. The answer can therefore come first in `content` on one call and after a `thinking` block on another, so locate it by its `type` and never by index.